**The Authorization URL for sharing a Zoom app**

The Authorization URL is the link a developer uses to share a Zoom Team Chat app under development with other users on the same account. The Zoom plugin's team-chat environment setup guide says to find Authorization URL on the Local Test page, click Generate, click Copy, and send the URL to team members. It adds a security restriction: beta apps can only be installed by members of the developer's Zoom account.